A team deciding whether to depend on a Swift package for reaching Claude through Apple's Foundation Models framework should know its maintenance terms. Upkeep is best effort, the code comes as is, and contributions from outside are not accepted, although bug reports and feedback are welcome as issues. These terms apply to anthropics/ClaudeForFoundationModels, the repository of the beta Claude for Foundation Models package.